**Which parts of Claude Platform on AWS actually go through AWS? I'm drawing the architecture for our platform team.**

Three things run through AWS. Authentication uses SigV4, the AWS request-signing scheme, and requests are signed with the service name `aws-external-anthropic`. Access control is handled by AWS IAM. Billing goes through AWS Marketplace.

What sits behind that AWS infrastructure is the Claude Developer Platform, operated by Anthropic. For your drawing, requests go to endpoints of the form `https://aws-external-anthropic.{region}.api.aws/v1/...`, and a workspace ID routes them to your Claude workspace. Label it separately from Amazon Bedrock, which is a different, partner-operated service that AWS runs. Short-term API keys are also supported where SigV4 signing isn't practical, such as in simple scripts.